**Video Merger: a briefing on the plugin**

Video Merger is a plugin listed in the Claude marketplace on claude.com. It works with a user's MegaScenes library, the collection of videos that the user holds in MegaScenes. According to its marketplace listing, the plugin's main job is to combine several of those videos into a single file.

**What goes in.** A merge takes at least 2 and at most 10 videos. These videos are ones already in the user's MegaScenes library.

**What the user controls.** Two choices belong to the user. The first is sequence, since the videos are joined in the order the user chooses. The second is trimming, which means cutting a video down before it is joined. Trimming is optional and applies to each video, so a merge can mix trimmed and untrimmed clips.

**What comes out.** The result is one MP4 file. Video Merger saves that file back to the user's MegaScenes library and supplies a download link for it. The library is therefore both where the inputs come from and where the finished video is stored.

**What else it does.** The listing names two abilities apart from merging. Video Merger can list the videos in the user's library, and it can show the user's account and credit balance.